A developer at an events agency is wiring up a "Connect Zoom" button in a single-page app. She needs to know what the app must prepare before the click, where to send the user, and what comes back.

The PKCE (Proof Key for Code Exchange) guide in the Zoom plugin of anthropics/knowledge-work-plugins lays out the first half of the flow. The app generates a `code_verifier`, a random secret, and derives the `code_challenge` as SHA256 of that verifier. It then sends the authorization request to `https://zoom.us/oauth/authorize` with two PKCE parameters:

```
code_challenge={HASH}
code_challenge_method=S256
```

`S256` indicates SHA256. Zoom stores the challenge during authorization so that it can be compared with the verifier at token exchange. After the user authorizes the app, Zoom returns an authorization code, which the app later exchanges for tokens.